# Backlog tickets for a cutover to Claude Platform on AWS

The four tickets below move a Python service from a first-party Claude API organization to Claude Platform on AWS, the Anthropic-operated Claude API platform accessed through an AWS account. The work is a cutover to a new organization, and the tickets run in order. They don't apply to Claude Enterprise (claude.ai) organizations, whose migration behavior differs.

**Ticket 1: Create the destination.** Sign up through the AWS Console before any other work starts. Done when the new Anthropic organization exists.

**Ticket 2: Rebuild access and configuration.** The first-party API keys, workspaces and Claude Console settings stay behind. Create workspaces in the new organization, then choose how the service authenticates: AWS credentials, or an API key. That key is generated in the AWS Console, not the Claude Console.

**Ticket 3: Update the integration.** Leave request bodies and response parsing alone, because the platform serves the Claude API at `/v1/{endpoint}` with the same shapes. Three things change:

- the base URL, which becomes `aws-external-anthropic.{region}.api.aws`
- the authentication method, as chosen in ticket 2
- the `anthropic-workspace-id` header, sent on inference and resource requests

The Anthropic SDK has a separate client class for this platform, which in Python is `AnthropicAWS` (in beta). List the platform features that the service uses and check each one, since some differ or aren't supported.

**Ticket 4: Shift traffic.** The team picks the schedule. This ticket is blocked until someone reviews rate limits, because every new organization is placed on the Start tier. If those limits are too low for production load, request higher ones in the Claude Console first.